Your own tooling, as a setup method for an Enterprise Frontier Safeguards (EFS, beta) customer-owned Amazon S3 bucket, means that you re-create the IAM roles yourself if Anthropic's access is removed. The new roles need the same names as the old ones. Their trust policies and permissions must match the file that the **Connect storage** dialog provided. Anyone who didn't save that file should contact their Anthropic account team.